**Q: We point Claude Code at a third-party model via `ANTHROPIC_BASE_URL`. What co-author line ends up on the commits?**

The commit trailer, meaning the line added at the end of a commit message, defaults to this:

```
Co-Authored-By: Claude Code
```

Claude Code 2.1.251 (August 28, 2026) made that the default when the active model isn't a recognized Claude model. A third-party model behind a custom `ANTHROPIC_BASE_URL` is one such case. The change was limited to that condition, and it concerned the default trailer.